**Checking how much of a Claude plan has been used**

After a long task that searched the web, ran code, or produced files, a person may want to see their usage, since such work generally consumes more than a quick question. In the unified Claude experience, which joins chat and Claude Cowork in a single conversation on Pro, Max, and Ultra plans and on Team and Enterprise plans with **Chat and Cowork unified** enabled, the place to look is **Settings > Usage**. Its direct address is claude.ai/settings/usage.